Five habits mark the engineers who create the most value with AI, in Anthropic's account. Picking problems that are worth solving comes first. The others are building on their company's own systems and data, carrying work through security review, changing how nearby teams work, and afterwards teaching colleagues so that the skills spread. Anthropic sets out this shared way of working in its description of Claude Frontier Academy.